**Questions about citations, cloud platforms and data handling on Claude Platform**

Citations let Claude point to the passages in your documents that back up its answer. These are common points of confusion about where the feature works and how it is classified for data handling.

**"We call Claude through Amazon Bedrock (bedrock-runtime). Is that treated differently from Amazon Bedrock?"**
For citations it isn't. Messages API citations work with all models on Amazon Bedrock (bedrock-runtime), just as on Amazon Bedrock and on Claude Platform on AWS.

**"Our Google Cloud setup is Google managed. Do we need the Anthropic managed option to get citations?"**
You don't. Claude Models on Google Cloud (Google managed) and Claude Models on Google Cloud (Anthropic managed) both support the feature in the Messages API, with no model left out on either.

**"Can citations be used under zero data retention?"**
The feature's zero data retention (ZDR) status is eligible, subject to one condition: restrictions apply to Covered Models, a category of models that Anthropic defines. Check whether the model you call falls into that category before describing your setup as ZDR eligible.

**"What is the HIPAA status?"**
Eligible. Citations qualify for HIPAA readiness.

**"Which endpoint do those two statuses cover?"**
The applicable endpoint is `/v1/messages`. Both the ZDR eligibility and the HIPAA eligibility of citations are stated for requests to that endpoint.

**"Is any of this beta?"**
Citations have stable status on the three Amazon platforms and on both Google Cloud variants.